The merge wave check is the fourth first check in the example merge-queue reference, fictional content in Anthropic's On-Call Kit (anthropics/oncall-kit). It holds that high commits per hour, combined with a latest trunk build that has finished green, is a wave and not an incident, and that triage should say so and stop. The condition matters: the build must be finished. If it is still running, the answer isn't known yet, because "absence of failures on an unfinished build proves nothing."